A warehouse operations lead, Kofi, has been retyping numbers from a stock-planning spreadsheet made in Claude into Excel. He would like the whole thing as a file instead.

His spreadsheet is a Claude Sheet, an Artifact with `artifact_type` `claude_sheets`, and the Compliance API's Download Code Artifact Content endpoint can export it. The request has to include `multi_file_format=zip`; no other form works for a Sheet.

```bash
curl "https://api.anthropic.com/v1/compliance/apps/code/artifacts/$ARTIFACT_ID/content?multi_file_format=zip" \
    -H 'anthropic-version: 2026-10-21' \
    -H "Authorization: Bearer $ANTHROPIC_COMPLIANCE_API_KEY"
```

What arrives is a ZIP archive containing exactly one .xlsx file, named `01-<id>.xlsx`, where `<id>` is an opaque identifier. All of the Sheet's tabs are in that file. Charts, conditional formatting and comments are among the things left out, and a formula that .xlsx cannot hold is written as its result.